# Go or no-go: judging one organization's readiness for an MCP tunnel

A company wants to connect internal MCP servers to Claude Enterprise through an MCP tunnel on Kubernetes. Its survey results are compared here with the requirements.

| Finding | Requirement | Verdict |
| --- | --- | --- |
| Enterprise plan, supported region | Both are required | Go |
| Account team not yet contacted | Access to MCP tunnels is requested from the Anthropic account team | No-go |
| API key creation turned off | An Owner can't create the tunnel's tokens without it | No-go |
| Free capacity of 2 CPUs and 2 GiB | Three pods at 1 CPU and 1 GiB of memory each | No-go |
| Helm 3.19, cosign 3, OpenSSL 3, `kubectl`, zsh | Helm 3.19 or later, cosign 3 or later, OpenSSL 3, `kubectl`, bash or zsh | Go |
| DNS allowed, outbound TCP 443 blocked | DNS plus outbound TCP 443 to the required hostnames | No-go |
| Servers use Streamable HTTP and require OAuth | Both, plus the limits for MCP servers | Check the limits |

The capacity row often surprises people. Two pods run normally, which the free capacity would cover, but a rollout brings a third.

Two questions were missing from the survey. The first is whether the organization has an IP allowlist. If so, an Owner must add the egress address of the deployment or of its forward proxy. The second is whether a tunnel from the research preview already exists in claude.ai. Its page would show a **Beta** badge or **Beta token**, or would lack a **Connect tokens** section, and the procedure for upgrading from research preview would need reading before the standard setup begins.